Tomasz, a solo game developer, has finished a level-editing utility and wants to introduce it to a community that follows new products. He expects to revise the announcement later, so he checks whether Claude can help with more than the first post.

The Product Hunt plugin for Claude says users can "create and manage" launches from their assistant, a launch being a product shared with the Product Hunt community. Its marketplace listing includes these launch-related tools among the 18 it names:

```
start_launch
open_launch_editor
prepare_launch_asset
submit_launch
update_launch
list_my_launches
```

The names cover starting, editing, preparing an asset, submitting, updating and listing one's own launches. For Tomasz, update_launch and list_my_launches are the names that speak to his concern about what comes after posting. He adds the plugin by choosing "Add to Claude" at claude.com/marketplace/plugins/product-hunt.